# Design Note: Thinking Depth in a Long-Running Claude Fable 5.1 Agent

## Context

Our coding agent runs long conversations on `claude-fable-5-1` through the Claude API. A large body of repository content sits in the prompt cache. Some turns involve hard planning, and others are routine edits.

## Constraint

Thinking cannot be switched off on Claude Fable 5.1. Its only mode is adaptive thinking, which is always on and leaves the model to judge how much thinking a turn needs. A manual token budget is not part of our design, because `budget_tokens` belongs to extended thinking on earlier models. Our control is the `effort` parameter, and leaving it unset on the Claude API gives `high`.

## Decision

We will use per-message effort, the Claude Platform feature for changing the effort level in the middle of a conversation. The change does not invalidate the prompt cache. Planning turns stay at `high`, and routine turns get a lower level.

## Rationale

Keeping the cache valid matters because writes cost far more than reads on Claude Fable 5.1. Per million tokens, a cache read is $0.25, a 5-minute cache write is $12.50, and a 1-hour cache write is $20. Writing is 50 or 80 times the price of reading.

## Note for future model changes

Effort defaults differ by model. Claude Opus 5.6 ($4 / $20 per million input / output tokens) and Claude Sonnet 5.6 ($2 / $10) also have always-on adaptive thinking, a 1M context window and 128K max output, with an October 2026 knowledge cutoff. Their default effort is `medium`, so a move to either should set the level explicitly.